**Q: What was Code with Claude: Extended San Francisco, and who was it for?**

Code with Claude: Extended San Francisco was an Anthropic event dated May 7, 2026, in San Francisco, CA. It was a second event alongside the main Code with Claude, held just for independent developers and early-stage founders. The program had three kinds of content: founder stories, builder deep-dives, and laptops-open workshops from Anthropic's Applied AI team. These were organized as a Founder stage, a Builder stage and a set of workshops, with demos and office hours scheduled throughout the day.